**We push both an MDM policy and a managed settings file, but Claude Code seems to use mostly one of them. Can it apply all of them?**

Yes. By default, Claude Code reads most keys only from the one managed source it selects. To have it apply every admin source your organization delivers, set `managedSourcesBehavior` to `"merge"` in the highest-ranked source you deploy:

```json
{
  "managedSourcesBehavior": "merge"
}
```

For any machine that doesn't receive server-managed settings, put the key in that machine's MDM profile too. The setting requires Claude Code v2.1.242 or later.

Check one thing before enabling it. Under `"merge"`, list entries from a lower-ranked source, such as `permissions.allow` rules and hooks, get added to the policy. Turn it on only when developers can't create or edit an MDM policy or managed settings file on their machines.